**How do I make sure only the bearer token is sent?**

*Both `ANTHROPIC_API_KEY` and `ANTHROPIC_AUTH_TOKEN` exist in our containers, and legacy code deletes `X-Api-Key` so that just the token goes to Claude.*

Delete that header-removal code outright. In the Python, TypeScript, Go, PHP, and Ruby SDKs for Claude API version `2026-10-21`, rewriting it to remove `Authorization` would strip the token itself.

Next, make the token the client's one credential. Your containers can't do that through the environment as they stand: with nothing passed in code and both variables set, the client uses the key. Either unset `ANTHROPIC_API_KEY` or pass the token explicitly, as in Python:

```python
client = Anthropic(auth_token=token)
```